**The nextflow-development skill: purpose, audience and workflow**

The Bio-Research plugin in Anthropic's knowledge-work-plugins GitHub repository includes a skill called nextflow-development. A skill here is a set of instructions that Claude follows for a particular kind of task, and this one covers running nf-core bioinformatics pipelines on sequencing data. It handles RNA-seq, WGS/WES and ATAC-seq data, which may come from local FASTQ files or from public GEO/SRA datasets.

Its intended users are bench scientists and researchers who have no specialized bioinformatics training but need to run large-scale omics analyses. The three analyses it names for them are differential expression, variant calling and chromatin accessibility analysis.

Each data type corresponds to one pipeline at a pinned version. RNA-seq goes to `rnaseq` 3.22.2, whose goal is gene expression. WGS/WES goes to `sarek` 3.7.1 for variant calling. ATAC-seq goes to `atacseq` 2.1.2 for chromatin accessibility. A bundled script can detect the data type automatically:

```bash
python scripts/detect_data_type.py /path/to/data
```

The skill still tells Claude to confirm the pipeline with the user before going further.

Work proceeds through a checklist of seven steps numbered 0 to 6. Step 0 acquires data if it comes from GEO/SRA. Step 1 is an environment check that must pass. Step 2 selects the pipeline with the user's confirmation. Step 3 runs a test profile, which also must pass. Step 4 creates the samplesheet, the CSV file that lists the samples and their files. Step 5 configures and runs the pipeline after the genome is confirmed with the user, and Step 6 verifies the outputs.

The skill triggers on mentions of nf-core, Nextflow, FASTQ analysis, variant calling, gene expression, differential expression, GEO reanalysis, GSE/GSM/SRR accessions or samplesheet creation.